A connected app (a connector) is tied to the saved data of a Claude-made iOS Home Screen widget, a beta feature on Pro, Max, and Ultra. Disconnecting or turning off an app the widget uses erases what was entered in the widget, and so does taking back the widget's access to an app. If the app is used by the widget's scheduled task, disconnecting it or turning it off erases the data only when Claude listed that app in the widget.